**Two ways out of the keyboard configuration error**

Supply an approval function, or disable the keyboard tools: either change clears the configuration error that a desktop driver for Claude can hit when it is constructed. The first fix is a `confirm` callable, and the second is made through `configs`. The error arises when the driver implements `type`, `key`, or `hold_key`. A driver with none of those methods can trigger it too, since an `execute` override is counted as implementing all three. The check sits in the constructor of `BetaAbstractComputerToolset20260801`, a beta class in the Python and TypeScript SDKs.